**Q: The model name in the road trip planner's header reflects what the session is really using, and isn't just an echo of my dropdown choice. Do I have that right?**

Yes. The header reads `session.agent.model`, the model in the Claude Managed Agents session's resolved `agent` snapshot. What you see is what the API resolved, not what the client asked for.

Picking a model in the header starts a new trip with a `model` override that applies to that session alone. The stored planner agent is left untouched, which is why "New trip" returns to the agent's configured model. This behavior belongs to the `managed-agents/roadtrip-planner` quickstart in the anthropics/claude-quickstarts repository.